`CLAUDE_CODE_RETRY_WATCHDOG` changes how Claude Code treats a streaming request that the API never answers with response headers, on a connection where the first-byte deadline runs. Without it, Claude Code aborts the request at the deadline, re-sends it within the retry budget (up to 10 retries for transient failures), and ends the turn with "No response from API" if the deadline fires for a re-send too. With it set, Claude Code keeps re-sending for as long as the budget lasts.